# Questions and answers: cleaning up after a wrong Claude Tag reply

Claude Tag (`@Claude` in Slack) posted an incorrect figure in a thread. These are the questions a team usually asks next.

**Where should the correction go?**
Put it in the same thread. State that the answer is wrong and supply the right one, which also guides what Claude tries next.

**Can Claude remove the wrong reply?**
Yes, provided that the conversation's current session (the one now working in the thread) posted it. Write "`@Claude` delete that reply" in the thread that holds the message. Claude deletes only when someone in the conversation explicitly asks.

**Will it also delete a colleague's message that quoted the figure?**
No. Your messages, other people's messages, and messages Claude posted before the current session began are all outside its reach.

**Can the deletion be reversed?**
It is permanent. If the removed message had started a thread, Slack keeps the replies beneath it. The message also remains in the session's transcript after it disappears from Slack.

**What if I delete the message that opened the thread?**
Claude stops working in that thread and the session closes, so leave the first message in place if you want another attempt there.

**How do we catch the error earlier next time?**
Open the source links Claude posted before anyone shares or acts on a result. Ask it to show its work with "which channels did you search?" or "show me the query you ran". When a number or fact matters, build the check into the request by adding "include the source for every figure" or "show me the query".